The tolerant parser in the Anthropic Python SDK builds `block.input` for each `tool_use` block in a Claude API stream. Under eager input streaming (`"eager_input_streaming": True`), it can hand back an input that is silently truncated or mistyped, for example at an unescaped inner quote. Code must therefore validate before running the tool, confirming that the input is a `dict` and that each required field, such as `path` and `contents`, is a `str`.

```python
args = block.input
if not (isinstance(args, dict) and isinstance(args.get("path"), str)
        and isinstance(args.get("contents"), str)):
    ...  # do not run the tool
```